**A `modelPricing` `multiplier` above 1**

The `multiplier` field of Claude Code's managed `modelPricing` setting, which scales reported costs, can be set above 1 and as high as 10 to mark every figure up. A markup requires Claude Code v2.1.271 or later. On earlier versions, a `multiplier` above 1 is ignored with a warning, and the rest of the setting is kept. This sample value raises every figure by 20%:

```json
{
  "modelPricing": {
    "multiplier": 1.2
  }
}
```